Holding other companies' Claude API keys makes the maintainers of a patent-summary service uneasy, and they want customers to pay some other way. Their lead asks what the switch would cost the service before anyone writes code.

Linked billing, within the Claude Platform OAuth beta (subject to change, and possibly unsuitable for production), bills a customer's Claude organization for requests that your app sends. Weigh two costs before moving anyone off their key.

First, you pay for whatever can't bill a customer: Message Batches, Claude Managed Agents and billable code execution. An organization that Anthropic has limited to billing customers can't use those features at all.

Second, the requests run in your organization, so your rate limits and data terms apply. The customer's zero data retention, BAA, CMEK and IP allowlist don't.